`ListUnfinishedMultipartUploads` is a statement on the maintenance role in Anthropic's Enterprise Frontier Safeguards (EFS) CloudFormation template for a customer-held Amazon S3 bucket:

```yaml
- Sid: ListUnfinishedMultipartUploads
  Effect: Allow
  Action: s3:ListBucketMultipartUploads
  Resource: {"Fn::Sub": "${RetentionBucket.Arn}"}
```

`RetentionBucket` is the template's bucket resource. Anthropic did not use this grant when the template was written; it is present so that a later use needs no stack update. The verify role's `ReadInventoryManifests` and `ListInventoryReports` statements are included for the same reason.